**The `details` object of a `compliance_review_item`**

`details` describes the flagged message inside a `compliance_review_item`, the object that a message read in the Safety Cases API (beta) returns.

| Field | Example value |
| --- | --- |
| `type` | `message` |
| `message_id` | `msg_01XFDUDYJgAACzvnptvVoYEL` |
| `model` | `claude-opus-5-6` |
| `content` | An object of type `create_message` |
| `content_unavailable_reason` | `null` |

Within `content`, `request` is the stored request and `response` is the stored response. When no response was stored, `response` is `null`.